**How to prepare for a debugging session with the Zoom plugin's debug-zoom-integration skill**

This guide is for developers whose Zoom integration is broken and who use the partner-built Zoom plugin for Claude, found in anthropics/knowledge-work-plugins on GitHub. The plugin's debug-zoom-integration skill is a set of debugging instructions for Claude.

**Step 1: Check that the failure is in scope.** The skill is meant for failures in auth, webhooks, SDK joins, MCP (Model Context Protocol) transport or real-time media workflows. It aims to isolate the failing layer, that is, the part of the integration where the problem sits, before any fix is proposed.

**Step 2: Gather the evidence.** The skill tells Claude to ask for five things, so it helps to have them ready:

- the exact text of the error
- the platform and the SDK or runtime in use
- a sample of the relevant request or payload
- an account of what worked and what failed
- whether the issue is reproducible or intermittent

**Step 3: Read the answer in four parts.** The skill specifies what a session should produce. The first part names the most likely failing layer. The second is a set of hypotheses in ranked order. The third is a short fix plan, and the fourth is a set of verification steps.

**Step 4: Apply and verify.** Work through the fix plan, then carry out the verification steps to see whether the failure is resolved.